**Q: Our notes always have BMI in the vitals and tobacco status in social history. That means Anthropic's procedure-coding skill will add the matching quality G-codes, doesn't it?**

No. The procedure-coding skill in anthropics/healthcare tells Claude not to output quality-reporting G-codes (the G8-/G9- range) or non-covered-item codes. Those codes report participation in a quality program or a coverage determination. Whether they belong on the claim depends on the practice's program enrollment and the payer, not on the clinical documentation. The skill states that a data point appearing in the note, such as BMI in vitals, a reviewed medication list or tobacco status in social history, is not by itself a reason to report the corresponding quality code.